`qty_verbatim` is a nullable number column in the consolidated dataset that the `data-consolidate` skill emits in the claude-for-manufacturing plugin. It holds a quantity exactly as the originating system signed it, and it is used where the sign was changed. The dataset contract defines `qty` on `sales_orders` and fulfilment rows as a positive quantity. When a system signs those lines negative, the dataset takes the absolute value for `qty`, adds the `sign_convention` integrity flag to the row, and preserves the negative figure in `qty_verbatim`.